**What's the checklist for adding auto-connect to a Claude connector I already run?**

Auto-connect is Claude's name for Enterprise Managed Auth, which lets organizations on Claude Team and Enterprise plans connect their users to your MCP server without per-user OAuth consent. Supporting it takes five steps:

1. Accept and validate identity assertions at your authorization server. An identity assertion is the signed JWT that Claude presents in exchange for an access token.
2. Let customer administrators register a trusted issuer of those assertions.
3. Add express admin setup. This step is recommended.
4. Test your implementation.
5. Declare support on your connector directory listing.

Keep the last step's condition in mind: Anthropic marks only Verified directory listings as supporting Enterprise Managed Auth.